**Q: The tutorial I'm following says to click "Connect" in the MCP Inspector, but I can't find that button anywhere. What am I missing?**

Your tutorial describes version 1 of the MCP Inspector, and you are most likely looking at version 2, which is what the Python MCP SDK's `mcp dev` command now starts. In version 2, you start your MCP server by turning on the switch on your server's card. That switch does the job of the old "Connect" button. In version 1, the inspector showed the status "Disconnected" until you clicked "Connect", which started the server. Version 2 also requires Node.js 22.19 or later.